**Handover memo: the session launcher for our Claude Managed Agents service (Java)**

You are inheriting the class that opens Claude Managed Agents sessions through the Anthropic Java SDK. It expects two things to exist already: an agent (the stored model, system prompt and tools) and an environment created with `client.beta().environments().create(...)`. The core of it:

```java
var session = client.beta().sessions().create(SessionCreateParams.builder()
    .agent(BetaManagedAgentsAgentParams.builder()
        .id(agent.id())
        .version(agent.version())
        .build())
    .environmentId(environment.id())
    .asyncTools(BetaManagedAgentsSessionAsyncToolsEnabledParams.builder().build())
    .title("Quickstart session")
    .build());
System.out.println("Session ID: " + session.id());
```

Three settings are decided here, at session creation: which environment to use, the async tools setting, and the title. Async tools are switched on by passing an argument-free `BetaManagedAgentsSessionAsyncToolsEnabledParams` to `.asyncTools(...)`. Import it from `com.anthropic.models.beta.sessions`.

If someone asks you to change the permission policy or the `web_fetch` / `web_search` settings, look in the setup code instead. We follow the minimal pattern, where those are configured on the agent's toolset when the agent is created. A one-session override of model, system or tools exists through the `agent_with_overrides` form of `agent`, and this launcher does not use it.

The log line with the trace link needs care. The base URL is `https://platform.claude.com/workspaces/default/agents/sessions/`, with `session.id()` added at the end. Our API key is not in the Default workspace, so `default` is wrong for us and the workspace ID replaces it:

```java
// workspaceId comes from our own configuration
System.out.println("Trace: https://platform.claude.com/workspaces/" + workspaceId
    + "/agents/sessions/" + session.id());
```

Anyone running the launcher with a Default-workspace key keeps the `default` segment.